**Question:** We run Claude through Vertex AI for one product and call the Claude API directly for another. Which of the two did the global endpoint pricing change touch?

**Answer:** Only the Vertex AI one fell within its scope. Anthropic introduced global endpoint pricing on September 29, 2025 for two platforms: Amazon Bedrock and Vertex AI. Claude API pricing was unaffected. When you compare costs from before and after that date, look for the effect in the product that runs on Vertex AI, and in any Amazon Bedrock workloads if you have them. A cost difference on the direct Claude API product around that time did not come from this change.